Oluwaseun has automated checks that fire when Claude Code reaches certain events, and they are defined in `.claude/settings.local.json`. He copied his skills and agents into a new plugin called `my-plugin`, but the checks have no folder to copy. His first idea was to tell teammates to paste the JSON into their own settings.

A Claude Code plugin can carry these hooks in a file of its own, `hooks/hooks.json` under the plugin root. From the project root, he creates the directory:

```bash
mkdir -p my-plugin/hooks
```

He creates `my-plugin/hooks/hooks.json` and copies the `hooks` object from his settings file into it. The format is the same, and the step is identical for hooks kept in `.claude/settings.json`. While a hook exists in both the settings file and `hooks/hooks.json`, it runs twice each time its event fires.